**Can a hook touch Claude's reply while it's appearing on screen? Would it get called per word, per line, or once?**

Claude Code's `MessageDisplay` hook event does this. It runs while an assistant message streams to the screen, and it works on batches of lines. Each time a batch of newly completed lines is ready to render, the hook runs once with those lines, and Claude Code shows your hook's replacement text in their place.

The number of calls depends on the message: a long one produces several, and a short one may produce only one. Batch boundaries follow how the text streams, so don't expect a particular grouping. Non-interactive runs, including Agent SDK queries and `claude -p`, call the hook once per message instead.